An access token printed by `gcloud auth application-default print-access-token` authenticates the curl request that reads a Claude external key config on Google Cloud (Anthropic managed). The project goes in `ANTHROPIC_GOOGLE_CLOUD_PROJECT` and the config's ID in `EXTERNAL_KEY_ID`:

```bash
curl https://claude.googleapis.com/v1/projects/$ANTHROPIC_GOOGLE_CLOUD_PROJECT/locations/global/claudeOrganization/invoke/v1/organizations/external_keys/$EXTERNAL_KEY_ID \
    -H 'anthropic-version: 2026-10-21' \
    -H "Authorization: Bearer $(gcloud auth application-default print-access-token)"
```

Sent to `claude.googleapis.com` with `anthropic-version: 2026-10-21`, this call is how Get External Key is invoked on that platform.